# Questions and answers: configuring an MCP App project manually

**Who should set up an MCP App by hand?**
MCP Apps are interactive UIs for Model Context Protocol servers, and the fastest way to start one is an AI coding agent with the MCP Apps skill. The manual path suits people who work without such an agent and people who prefer to understand the setup. It has four stages: create the project structure, install dependencies, configure the project, and implement the server and UI.

**Which files does a typical TypeScript project contain?**
The root holds `package.json`, `tsconfig.json`, `vite.config.ts`, `server.ts` and `mcp-app.html`, and the UI module lives at `src/mcp-app.ts`. Server code stays separate from UI code, with `server.ts` responsible for registering the tool and serving the UI resource.

**Does one `tsconfig.json` cover both halves?**
Yes. The setting `"include": ["*.ts", "src/**/*.ts"]` matches the server code in the root and the UI code under `src/`. The compiler options are `"target": "ES2022"`, `"module": "ESNext"`, `"moduleResolution": "bundler"` and `"outDir": "dist"`, with `strict`, `esModuleInterop` and `skipLibCheck` all set to `true`. ESNext modules with bundler resolution work well with Vite.

**How does Vite know which page to bundle?**
The `rollupOptions.input` value in `vite.config.ts` names `mcp-app.html`. The `viteSingleFile()` plugin bundles the UI and its assets into a single HTML file, and `outDir` sends the output to `dist`.

```typescript
import { defineConfig } from "vite";
import { viteSingleFile } from "vite-plugin-singlefile";

export default defineConfig({
  plugins: [viteSingleFile()],
  build: {
    outDir: "dist",
    rollupOptions: {
      input: "mcp-app.html",
    },
  },
});
```